Bondery's plugin for Claude marks five of its six skills with an access level. Three of them, catch-up, get-to-know and reach-out, are read only. The other two, remember and share-person, need Full access. The remember skill saves people, conversations or notes in Bondery, and share-person emails contact cards to one or more people.